A solo trademark attorney has not hooked up any legal research services yet. A client has just sent a proposed name for a dog-grooming service, and he wonders whether a first-pass screen is still worth running and whether it would hide the gap.

The `clearance` skill in the `ip-legal` plugin of Anthropic's anthropics/claude-for-legal repository addresses this case directly. It tells Claude to run the similar-marks search against whatever is connected: Solve Intelligence, CourtListener, Descrybe, or another available MCP. When nothing is connected, the instruction is to say so in the output and proceed with the likelihood-of-confusion factor analysis only. The attorney can run `/ip-legal:clearance` now and read the memo knowing that no similar-marks search was performed. The connected integrations determine which searches can run and what gets attributed in the output.